Two projects sit on Farid's desk at a software consultancy. One app only shortens product descriptions. The other receives bug reports, feature ideas, refund requests and how-to questions. He has to decide which deserves sorting logic in front of Claude.

The pattern in question is a routing workflow, which categorizes input first and directs it to a specialized pipeline. It works best under these conditions:

- The application handles distinctly different types of requests.
- The request types need different processing approaches.
- Quality is to be optimized over simplicity.
- 3-10 meaningful categories can be clearly defined.

The second app fits if the client values quality over a simpler build: it has four distinct categories, within the 3-10 range, and a refund needs different handling from a bug report. The description shortener has one kind of request, so it misses the first condition.